**Who picks the subject for a practice essay in the law-student plugin, me or Claude?**

Either can. The `/law-student:bar-prep-questions` skill, in Anthropic's claude-for-legal repository, takes the essay subject from the student's weak areas or lets the student choose. One limit applies in both cases: the subject is constrained to those actually tested on the student's exam. That limit matters because, as the skill notes, the NextGen Bar Exam and the traditional UBE test materially different subjects, and it calls studying the wrong list the one mistake that isn't recoverable.